A translation bureau copies a working session request for its glossary agent, changes only the environment ID to one backed by the bureau's own server, and receives this 400 error:

```
Environment env_... is a self-hosted environment. `resources` are not supported with self-hosted environments.
```

The request still lists an attached glossary file and a GitHub repository. In Claude Managed Agents (beta), a self-hosted environment (`config.type: "self_hosted"`, tools running on the customer's infrastructure) refuses resources of type `file` and `github_repository` with that message.

Despite the broad wording of the error, one resource type is accepted: `memory_store`, and no other. The bureau removes the two rejected entries. To deliver the glossary and the repository, it puts pointers in `sessions.create(metadata={...})` and has its orchestrator fetch or clone them before dispatch.